**Our deploy workflow is sitting there waiting for approval. Claude Tag has Read and write on the repo and already re-ran the failed jobs for me, so can I just have it approve the deployment as well?**

No. Acting as the Claude GitHub App in a channel, Claude Tag can't approve a GitHub Actions workflow run that's waiting on approval, and it can't approve that run's pending deployments. If you ask, the request is refused with a `403`, whatever else the **Read and write** grant allows.

A held run or pending deployment is a checkpoint that GitHub inserted for a person, and approving it releases that checkpoint. Go to the repository on github.com, open the **Actions** tab, and give the approval from there.